**Memo to on-call engineers: keep old CA fingerprints within reach for Claude Enterprise MCP tunnel checks**

In a compromise response, you give an Owner a list of the certificate authorities (CAs) that belong on each Claude Enterprise MCP tunnel. Printing the CA fingerprint of each install starts that list but might not complete it, because a tunnel's proxy can use an old CA that the command doesn't print. You and the Owner fill the gap together.

Ask these questions about each tunnel:

1. Did a CA replacement fail or stop partway, or was a CA lost? If so, might any proxy, including one on an added host, still serve the old server certificate?
2. Does an install that has ever connected to this tunnel print nothing?
3. Does such an install print a fingerprint that an Owner can't find under **Certificates** on the tunnel's page?

A yes to both parts of question 1, or a yes to question 2 or 3, means that you add the old CA's fingerprint from your records.

An omission matters because of what revocation does. Any install that still uses a revoked CA fails its requests immediately, until an Owner adds the CA again or you replace it, and a CA whose key could be exposed is never added again.

If one of these cases applies, a running proxy might still serve the CA, and you have no record of its fingerprint, tell the Owner. The Owner then leaves every certificate on that tunnel unrevoked, contacts your Anthropic account team, and continues checking the tokens.